**One plugin in my Claude Code marketplace lives in its own GitHub repo. If I misspell the repo, when do I find out?**

You find out at install time. Claude Code first fetches a `github`, `git-subdir` or other remote source when the plugin is installed, so a wrong `repo` or `path` appears then. Take these two `source` values from entries in `marketplace.json`:

```json
{ "source": "github", "repo": "your-org/my-first-plugin" }
```

```json
{ "source": "git-subdir", "url": "your-org/monorepo", "path": "tools/my-first-plugin" }
```

If the `repo` in the first or the `path` in the second points to the wrong place, `claude plugin validate` can still pass, because it reads only files inside the marketplace directory. Install each remotely sourced plugin on your own machine before you share the marketplace.